To automate a data workflow that has several steps, from preparation through to analysis, a Snowflake customer can build and deploy an agent that Claude powers. Such agents operate on governed data and come with observability and spend controls, according to Snowflake's Claude Marketplace listing. Snowflake's name for them is Cortex Agents.